Priya maintains internal tools at a freight company and has been asked to put a bot in the company's Zoom chat. Before designing anything, she wants to see how working bots are put together, and she would prefer one digest to a stack of repositories.

The Zoom plugin for Claude, kept in the `partner-built` folder of Anthropic's `knowledge-work-plugins` GitHub repository, contains such a digest. Its team-chat skill includes the reference file `partner-built/zoom-plugin/skills/team-chat/references/samples.md`. That file analyzes 10 official Zoom Team Chat sample applications and extracts their patterns and best practices. An overview table lists each sample's language, complexity and best use. The language column never changes: all 10 samples are written in Node.js, so Priya can compare their approaches without switching languages.